**Q: In Python I keep looking for `external_storage` directly on the client object and can't see it. Where does the Anthropic SDK put the EFS bucket listing?**

It sits under the beta namespace, at `client.beta.organization.external_storage`. External Storage is the Admin API's term for buckets registered for Enterprise Frontier Safeguards (EFS). This Python example collects the IDs of one customer's buckets:

```python
client = anthropic.Anthropic()

storages = client.beta.organization.external_storage.list(
    user_profile_ids=["uprof_011CZkZCu8hGbp5mYRQgUmz9"],
)

bucket_ids = [storage.id for storage in storages]
print(bucket_ids)
```

You can iterate over what `list` returns, and `storage.id` gives the ID of each item. Swap in your customer's user profile ID; `user_profile_ids` accepts up to 10 of them.